# Memo to a new teammate: why our gateway rewrites requests for Claude Opus 5.5

Our internal services still build Claude API bodies written for older models. This Python function cleans a body before it goes to `claude-opus-5-5`:

```python
def clean_for_opus_5_5(body: dict) -> dict:
    for key in ("temperature", "top_p", "top_k"):
        body.pop(key, None)
    if body.get("thinking", {}).get("type") in ("disabled", "enabled"):
        del body["thinking"]
        body.setdefault("output_config", {})["effort"] = "low"
    if body.get("tool_choice", {}).get("type") in ("any", "tool"):
        body["tool_choice"] = {"type": "auto"}
    return body
```

**The sampling loop.** Any of the three parameters is a 400 on Claude Opus 5.6, Claude Sonnet 5.6, Claude Opus 5.5, Claude Opus 5, Fable 5/5.1/5.2 and Opus 4.8/4.7. Claude Sonnet 5.6 can accept a default value before API version `2026-10-21`.

**The thinking branch.** Claude Opus 5.5 answers `"thinking.type.disabled" is not supported for this model. ...` at every effort level, or names `"thinking.type.enabled"` for the budget form. We drop `thinking` and lower `output_config.effort`, and `low` is our own pick. The fixed budget, `{type: "enabled", budget_tokens: N}`, fails on every model in the sampling list, where `{type: "adaptive"}` replaces it. It also fails on Claude Haiku 5.5, though Claude Haiku 4.5 accepts it on every API version. Fable 5/5.1/5.2 and Mythos 5/5.1/5.2 reject `disabled` too, and the remedy there is omitting `thinking`.

**The tool branch.** Forced tool use returns `tool_choice: type "tool" and "any" are not supported for this model.` on Claude Opus 5.5/5.6, Claude Sonnet 5.5/5.6, Claude Fable 5.1/5.2 and Claude Mythos 5.1/5.2. Run `count_tokens` and Batches bodies through this function too, because they hit the same error. The caller must add a prompt instruction to use the tool, plus `strict: true` for schema-valid arguments, or move to structured outputs.